**Questions and answers: how far Conversations & SMS for GoHighLevel reaches**

*Does this MakeBox plugin handle only conversations?*
No. The marketplace listing for Conversations & SMS for GoHighLevel says that a user receives all MakeBox tools for GoHighLevel. It counts more than 700 actions, covering contacts, calendars, deals, workflows, invoices, emails, social posts, AI agents and more.

*Which part of the plugin deals with those other areas?*
The plugin is organized into skills, which are named tasks with a description of when to use them. The one called more-gohighlevel-tools reads or changes any part of GoHighLevel other than conversations. It also shows everything that MakeBox can do there.

*When is more-gohighlevel-tools supposed to be used?*
According to its description, it is for cases in which no other installed skill fits, and it is always to be used before the first tool call.

*Is a separate plan needed for the wider tool set or for other MakeBox plugins?*
The listing says that a single MakeBox plan covers all the tools and also all MakeBox plugins for GoHighLevel.

*Can the plugin look at many messages together instead of one thread?*
Yes, through the export-messages skill. It reads every GoHighLevel message of a chosen period and converts the material into three things for review: a table, numbers and topics.

*What kind of request calls for export-messages?*
The skill is meant for someone who asks to export or download messages, SMS or emails. Its description also mentions the question of how many texts were sent.